No Claude account is needed to view or use one kind of legacy artifact through its public link; a sign-up prompt appears only when a visitor reaches features that use Claude. Those features draw on the usage limits of the signed-in visitor, who can copy and save the artifact when on a Free, Pro, Max, or Ultra plan. The link survives the publisher's later upgrade to Team. All of this describes a published chat artifact, created with the "Publish" button on Free, Pro, Max, and Ultra plans.